After six days of hiking with his laptop asleep at home, Mateo opens the lid and braces for six daily code reviews to launch at once. Only one starts, along with a notification.

That is the catch-up behavior of local scheduled tasks in Claude Code Desktop (Claude Desktop 1.1.5368 or later). When the app starts or the computer wakes, Desktop checks whether each task missed any runs in the last seven days. If a task did, Desktop starts exactly one catch-up run, for the most recently missed time, and discards anything older. A daily task that missed six days therefore runs once on wake, and Desktop shows a notification when the catch-up run starts.

The five earlier runs won't be replayed. If Mateo needs a review on every day he is away, a cloud scheduled task runs even when his computer is off.